Version 2.17.0 of `ant`, the Anthropic CLI, is the dividing line for an `ANTHROPIC_PROFILE` that names a profile (a saved Claude API login) that doesn't exist. From that version the command errors, unless `ANTHROPIC_API_KEY` or `ANTHROPIC_AUTH_TOKEN` is set. Older versions pass over the name without a note and make no attempt to use the active profile. If no key, token, federation or platform settings are present either, the request is sent with no credential.